**Four mistaken beliefs about the Anthropic Python client**

Each claim below concerns the `anthropic` package, the Python SDK for the Claude API, and each one is wrong.

**"The API key has to be passed to the constructor."** The constructor does accept one, written `anthropic.Anthropic(api_key="your-api-key")`. That form is reserved for cases where a particular key must be injected. In other cases, `anthropic.Anthropic()` with no arguments, which finds credentials in the environment, is the preferred choice.

**"Calling `with_options()` changes my client from then on."** The overrides apply to a single call and the client is not mutated:

```python
client.with_options(timeout=5.0, max_retries=5).messages.create(
    model="claude-opus-5-6",
    max_tokens=1024,
    messages=[{"role": "user", "content": "Hello"}],
)
```

After this request to `claude-opus-5-6`, the next call made directly on `client` uses the settings that `client` had before.

**"Without a `timeout` argument, a request can wait forever."** A default of 10 minutes applies. Exceeding the timeout leads to `anthropic.APITimeoutError`. Timed-out requests are also retried, up to the count in `max_retries`.

**"Any `httpx` object can be handed to the SDK."** With version 1.0 or later this breaks. A timeout, client, transport or limits object from the `httpx` package is rejected, or it fails at request time. Code that imports the HTTP library for itself should write:

```python
import httpx2 as httpx
```

With that alias, a name such as `httpx.Timeout` refers to the `httpx2` version of the class.